A sixth-grade teacher uploads a lesson from his school's science curriculum and expects the tiered worksheets to repeat its student directions word for word. If the curriculum is OpenSciEd (OSE), the `k12-lesson-differentiation` skill directs Claude not to do that. The skill's science reference, in Anthropic's GitHub repository anthropics/k12-teacher-skills, gives a copyright rule: "do NOT reproduce OpenSciEd (OSE) student-facing text verbatim". The rule covers investigation instructions, phenomenon descriptions, and CER (claim, evidence, reasoning) prompts drawn from OSE materials. The skill counts OpenSciEd use as confirmed when the teacher says so or when the uploaded lesson contains OSE markers such as Driving Question Board references. The teacher should therefore expect worksheet wording that differs from the OSE student-facing text.